An engineer at an airline's crew-scheduling vendor needs one colleague to have far more monthly Claude Enterprise headroom than the rest of the team while a roster outage is open. Her first draft passed the number 5000, meaning dollars.

The Spend Limits API, offered to Claude Enterprise organizations only, writes a per-user override: a cap for one member that takes the place of the inherited default. The `amount` is a decimal string in minor units, so in a currency counted in cents, `"500000"` is 5,000 whole units. With the Python SDK:

```python
client = anthropic.Anthropic()

override = client.beta.organization.spend_limits.set(
    scope={"type": "user", "user_id": "user_01AbCdEfGh"},
    amount="500000",
    period="monthly",
)

print(override.id, override.amount)
```

`scope` names the member and `period` makes the cap monthly. The result carries `id` and `amount`. This call needs an Enterprise Admin API key holding the `write:spend_limits` scope.